Last week's report at a sporting-goods brand listed 214 Claude projects, and this week's lists 213, yet no row shows a removal timestamp. The developer's "recently removed" panel relies entirely on that timestamp and came up empty.

The Compliance API for Claude Enterprise treats user deletion differently for the two project kinds. A classic project, which bundles chats, stays in the list after a user deletes it, with `deleted_at` set. A project in the new projects experience (`is_coordinated: true`) disappears instead: the API stops returning the project and its files, and the project's sessions are deleted along with it.

The panel therefore needs two checks. For classic projects, it looks for a populated `deleted_at`. For projects in the new projects experience, it compares the current full listing with previously stored IDs, paginating until `has_more` is `false` before deciding that one is missing.